**Q: Our team reaches models through a gateway with its own model IDs, and Claude Code says my model "isn't recognized". What does it do with a name it doesn't know?**

It warns you that it is assuming a context window, and it states the number of tokens it assumed. This happens with names such as gateway or custom model IDs:

```
Model "<model>" isn't recognized · context assumed to be <N> tokens
```

Compare that number with your model's actual window, since it's an assumption.

A mistyped name gets a different response, in which Claude Code suggests a correction:

```
Model "<model>" isn't recognized · did you mean "<suggestion>"?
```

Both warnings also have longer forms that begin `Claude Code doesn't recognize the model "<model>"`.